A team whose extraction pipeline sends schemas to a Claude 5.5 or earlier model, such as Claude Opus 4.8, might wonder whether its traffic could land on a newer model with different structured outputs behavior without anyone changing code. That move happens only when the request spells out a model later than Claude 5.5, either as the `model` value or inside a `fallbacks` entry. Pointing `model` at an alias is not such a change, because a model alias doesn't move a schema-bearing request past Claude 5.5.